Tomás is moving a library from Java 8 to Java 17, and several tests already fail on Java 8. He wonders whether those old failures should be repaired along the way.

The code-modernization plugin for Claude Code calls this kind of same-stack upgrade an uplift, and it treats those failures as behaviour to preserve. What fails on the old runtime is part of the oracle, the reference the new code is compared with, so it is reproduced, not fixed.

The plugin's live pane (early access, enabled with `CLAUDE_CODE_ENABLE_FUNCTION_HOOKS=1`) passes this along through x-ray notes, context attached to Claude's reads of legacy files. In an uplift the note carries three things: the module's baseline, meaning what the tests did on the old runtime; where the module stands in the working copy; and the deltas that the delta catalog cites the file under.